Mei, a marketing analyst, has a dashboard open in her browser with a line chart she needs numbers from. The tool offers no easy export, and only a few points on the chart carry labels. She has been estimating the rest by eye against the axis.

Claude in Chrome fits this problem because it reads visual data. When Mei points Claude at a chart in her browser, Claude extracts the underlying numbers, not just what is labeled. This works on dashboards, reports, and data tools that don't offer easy exports. In a Claude Cowork task, where Claude connects to websites through Claude in Chrome, she can direct Claude to the chart and have it combine those numbers with data from her local files in the same conversation, producing a single output such as a comparison chart.